The Claude Tag API (beta, Claude Enterprise only) suits five kinds of work around Claude Tag, which is Claude acting as a teammate in Slack. It can turn Claude on only in approved channels, support keeping configuration in version control, let Terraform manage Claude Tag, audit Claude Tag settings, and let a script give a channel its tools. It does not cover everything: some tasks remain in claude.ai, and connecting a Slack workspace is one of them.